Migrating fast mode code away from Claude Opus 5 raises two questions. Can the header go? Yes: the `fast-mode-2026-02-01` beta header, required for the research preview on Claude Opus 5, is optional for Claude Fable 5.2 Messages API requests on the Claude API, and Claude Mythos 5.2 Messages API requests don't need it either. Should the setting stay? Not in Claude Managed Agents, and not when the destination model is missing from the fast mode availability list. In both cases remove:

```text
speed: "fast"
```